Ruby applications that call the Claude API have an official library built in two layers. The lower layer is largely generated from the OpenAPI spec. The upper layer is written by hand: credentials, middleware, examples, and helpers for streaming, tools, input schemas and platform clients, with those helpers kept in `lib/anthropic/helpers/**`. Together the two layers make up the `anthropic` gem, the Anthropic SDK for Ruby, whose repository is anthropics/anthropic-sdk-ruby.